**Questions and answers: why grouped usage numbers do not match expectations**

These answers concern `GET /v1/organizations/analytics/user_usage_report`, the legacy per-user token report for Claude Enterprise organizations, which needs the `read:analytics` scope. Its replacement for new integrations is `GET /v1/organizations/analytics/usage`.

**Our team rows add up to more than the whole organization used. Is that a bug?**
No. Grouping by `rbac_group_id` uses any-membership semantics: someone in several RBAC groups contributes their full usage to each group's rows. Named-group rows overlap, so their sum can exceed the organization total. The same query without `group_by[]` gives the true figure.

**A member uses chat daily but has nothing under `chat` when grouped by `product`. Where did it go?**
Check `chat_cowork_unified`. This value stands for Chat and Cowork unified, meaning Cowork's features inside claude.ai chat. Once a member has it turned on, their chat and Cowork usage is reported there rather than under `chat` or `cowork`. It is accepted as a filter only where Chat and Cowork unified is available.

**Does `science` show everything related to Claude Science?**
Not necessarily. The value is Claude Science, but use of the Claude Science plugin in chat and Cowork can appear under `chat`, `cowork` or `chat_cowork_unified` instead.

**Claude used a member's connectors during a meeting. Why is that missing from `claude_meetings`?**
That value is reserved for work that Claude Meetings runs for the organization rather than for a user account. Other Claude Meetings usage, including connector use in a meeting, is reported as the member's own usage.

**Can Claude Meetings work show up under another product?**
Yes. Some of the work run for the organization is reported under `claude_code`, including work from before the organization's reports began to show `claude_meetings`.